Inflows minus outflows gives the net cash position, and it is computed separately for days 0–30, 31–60 and 61–90. On the inflow side are receivables (AR) due in that period, shifted by mean payment lag, which is how many days payment takes on average to arrive. On the outflow side are payables (AP) due in the period together with fixed costs landing there. This three-window method is how the cash-flow-snapshot skill in Anthropic's Small Business plugin forecasts cash.